For people who want to simplify real estate transactions and automate back-office tasks through Claude, the Claude marketplace on claude.com lists a plugin aimed at that work. Those two goals are the ones its listing states, alongside the description "built for faster, smarter workflow." The plugin's name is BoldTrail BackOffice.